**My lead asked me to put our running Bedrock agent behind human approval. I've never touched its config. Where do I start, and where does it end?**

Claude Managed Agents on Amazon Bedrock (beta) needs five steps:

1. Read the agent and update it with `{"type": "always_ask"}` on the toolset's `default_config.permission_policy` and each `configs` entry showing another policy.
2. Read it back and update any entry that still differs. Both updates replace `tools`, so resend everything you're keeping.
3. Update any coordinator that lists the agent to name the new version, sending its whole agent list with the other entries' `version` values.
4. Check how sessions start. Those naming an older version or overriding tools miss the change.
5. Archive existing sessions of the agent, or of a coordinator listing it, and start new ones.